**Claude Code Review and Claude Security under the HIPAA configuration**

Claude Code Review reviews GitHub pull requests, and Claude Security is a managed service that monitors repositories. Both are unavailable in a Claude Enterprise organization while the HIPAA configuration is applied. The HIPAA configuration is an organization setting that brings Claude Code (local mode) and Cowork (local mode) under the organization's Business Associate Agreement (BAA) with Anthropic. The two features are off entirely, with no setting to turn them on, so the question of BAA coverage does not come up for them.